**Getting the same validation logic on every use**

Consistency across uses is one advantage that a pre-made script has over code Claude generates on request, alongside better reliability and savings in tokens and time. For that reason, an Agent Skill with a deterministic operation should not instruct Claude to produce the code itself. Where the operation is validating a form, the author bundles a finished script, for instance `validate_form.py`, in the Skill's directory.